**Format of `rbac_group_id`**

`rbac_group_id` identifies the RBAC group (team) behind a row of `GET /v1/organizations/analytics/user_cost_report`, a legacy report for Claude Enterprise organizations. It is populated only when `rbac_group_id` is in `group_by[]`. The value uses the public tagged spelling `rbac_group_...`, matching the activity resources, so one team has one ID across resources. A returned value round-trips as an `rbac_group_ids[]` filter value.

```bash
curl -G https://api.anthropic.com/v1/organizations/analytics/user_cost_report \
    -H 'anthropic-version: 2026-10-21' \
    -H "Authorization: Bearer $ANTHROPIC_API_KEY" \
    -d 'starting_at=2026-09-01T00:00:00Z' \
    -d 'group_by[]=rbac_group_id'
```